**Finding where a Claude prompt breaks down**

A prompt that works on typical inputs may still fail on unusual ones. Locating those edge cases, giving a rating to each individual result, confirming steady performance over varied inputs, and noticing patterns worth fixing are the jobs of the Evaluation tool for prompts. Developers use it to make AI applications more robust and reliable. A test question in the Claude Cookbook's RAG (retrieval augmented generation) guide of July 2, 2024 listed these uses, and the answer generated in that run added context about beta status and a feedback process.